**Similar folder names stay separate in a memory listing**

Folders with overlapping names, such as `notes` and `notes-archive`, can sit side by side in a Claude Managed Agents memory store (beta, path-addressed text documents). Asking for `/notes/` brings back `/notes/todo.md` and skips `/notes-archive/todo.md`, since the comparison works on complete path segments. Keep the closing slash, which is mandatory. To see the archive, request it by its own name; in Python the filter is `path_prefix`:

```python
page = client.beta.memory_stores.memories.list(
    store.id,
    path_prefix="/notes-archive/",
)
```